Getting an answer from an AI leaves open the question of whether the answer is any good. Someone has to judge the output, the process behind it, and the way the AI behaved along the way. Claude Academy's AI Fluency Framework Foundations course treats that thoughtful evaluation of AI outputs, processes and behaviors as a competency of its own within the AI Fluency framework and calls it Discernment.